A computer science student wants to learn how a real library draws live video in React, so she opens the code of Zoom's React SDK and looks for the visual building blocks.

In the `@zoom/videosdk-react` code, the React components live in `src/components/`, and there are five of them:

- `VideoPlayerComponent` renders an individual participant's video stream.
- `VideoPlayerContainerComponent` is the required container that must wrap all video players.
- `ScreenSharePlayerComponent` renders screen share streams.
- `ScreenShareContainerComponent` is the required container for screen share players.
- `LocalScreenShareComponent` shows the local screen share preview.

The main exports are in `src/index.ts`, which sits beside the `components/` folder and a `hooks/` folder for the custom hooks. The student can read the five as two player-and-container pairs plus one local preview. This layout is recorded in the React hooks reference of the Zoom plugin in anthropics/knowledge-work-plugins.